**Q: I assumed an Anthropic service account is just a bot user, so I was going to set up a shared mailbox for it and sign in to the Claude Console as it. Is that right?**

No mailbox is needed, and you can't sign in as one. A service account (its ID looks like `svac_...`) is a named, non-human identity that lives at the organization level of your Anthropic organization. In contrast to a human user, it has no email address, no password, and no Console login. Its job is to be the principal behind a credential: both a service account key and a federated token from Workload Identity Federation act as a service account.